**Risk register: gaps that remain after enabling file checks**

*Scope:* file checks, the Inference hooks beta for Claude Enterprise in which an AI security server allows or denies a member's claude.ai upload before storage. "Gap" below means content that isn't checked, or isn't always checked.

**R1. Overreliance.** File checks reach some uploads on claude.ai, not every Claude product or every path to Claude. They are not a hard boundary, and a member who sets out to bypass them can. *Treatment:* regard any upload type that isn't listed as covered as possibly unchecked.

**R2. Other products.** The Files API, Claude Tag, Claude in Chrome and cloud sessions are gaps. A chat that continues as a cloud session counts as one.

**R3. Claude Code and Cowork.** Both products are gaps. *Partial coverage:* a project document is checked when either one writes it on a member's computer while signed in with the member's account. Project documents that a member saves are checked too.

**R4. Connectors.** Files that Claude fetches or sends through a connector are gaps, and so is text that syncs from a connected source such as Google Drive. *Partial coverage:* a file that a member attaches from a connector and that is stored as a file, such as an image, is checked.

**R5. Content that members don't upload on claude.ai.** Gaps include meeting content, files that Claude moves from a linked computer, and files from email, Slack, Discord or Microsoft Teams.

**Reviewed, no separate entry.** Zero data retention and customer-managed keys don't change how file checks work, so R1 to R5 read the same for organizations that use either.